At a furniture retailer, the shared gateway that all teams call Claude through cannot pass along beta headers. The team behind the delivery rescheduling agent still wants customers to see short notes on what the agent is doing between lookups.

Claude Sonnet 5.5 (`claude-sonnet-5-5`) offers a route that needs no beta. Setting thinking `type: "between_tools"` returns the text of progress updates, the notes that Claude writes between tool calls. With that setting the response contains no reasoning blocks, and each `thinking` block that has text is an update, so the app can show it directly.

Two details affect the display code. On Claude Sonnet 5.5, only notes longer than a sentence or two become updates, and shorter remarks arrive as `text` blocks. An update block can also be empty, in which case the app shows nothing for it.